An administrator who wants Claude Desktop on 3P to ignore the operating system's proxy settings and use one specific HTTP proxy, for both the app and the agent, sets a string key introduced in version 1.44121.1. Requests then fail whenever that proxy cannot be reached, with no direct connection as a fallback. The setting chooses a path for traffic, so it should not be treated as a control on network access. Its in-app name is Proxy server URL, and the key is `egressProxyUrl`.